Research agents, workflows that combine multiple datasets and structured analysis under complexity went to Claude Opus 4.6, while most content generation and reasoning went to Claude Sonnet 4.6. Dividing tasks between two models in this way is called a split-model approach in Anthropic's case study. The team that described working this way is Pressmaster, a startup that turns interviews with founders and executives into published content.